**A customer returns after a break and clicks again**

A customer clicks your Linked billing link button, leaves for a quarter of an hour, then clicks once more. The back end must repeat the pushed authorization request (its call passing the approval's details to `auth.claude.com`) for this second click. The value from the first response has lapsed, since its life is 10 minutes, and it would have been spent after one use anyway. That value is `request_uri`. Linked billing is in beta under Claude Platform OAuth.